The technical lead at a regional internet provider wants his support app to choose the code that an agent uses to join a customer's session, so that it matches a number the team already has on hand. The Zoom Cobrowse SDK supports custom PINs through two config options, described in the API reference of the partner-built Zoom plugin in Anthropic's knowledge-work-plugins repository.

| Option | Type | Description |
|---|---|---|
| `byop.enabled` | boolean | Use custom PINs |
| `byop.pin` | string | Custom PIN value |

The two options do separate jobs. Setting `byop.enabled` to `true` turns on the use of custom PINs, and `byop.pin` holds the value itself. The PIN is typed as a string, so he writes it in quotes even if it is all digits, then passes the config to `new ZoomCobrowse(config)`.